**Q: I'm new to this. Could someone show me a complete curl command for updating an API key in my Anthropic organization, including how to authenticate?**

Here is the reference call for the Claude API's beta Update API Key endpoint, `POST /v1/organizations/api_keys/{api_key_id}`:

```bash
curl https://api.anthropic.com/v1/organizations/api_keys/$API_KEY_ID \
    -H 'Content-Type: application/json' \
    -H 'anthropic-version: 2026-10-21' \
    -H "Authorization: Bearer $ANTHROPIC_API_KEY" \
    -d '{}'
```

`$API_KEY_ID` is the ID of the key to update. Authentication happens in the `Authorization: Bearer` header, filled from the `$ANTHROPIC_API_KEY` variable. The body is JSON, which the `Content-Type` header declares. This version sends the empty object `{}`; to make a change, add the optional `name` or `status` parameter to it, for example `-d '{"status": "archived"}'`.